Formatting is not checked by CI in the Anthropic SDK for Python repository, so reviewers flag as Important any code that this script would change, for example tests lacking blank lines between them:

```sh
./scripts/format
```

Documentation style is also reviewed. Markdown docs and the `examples/` directory write request params as dict literals, and a `*Param(...)` constructor there is a finding. Both checks are among the repository-specific rules in REVIEW.md of anthropics/anthropic-sdk-python.